An objections memo and a `triage.md` file (the analysis of scope, merit, options and recommendation) are what in-house counsel get from Anthropic's Litigation Counsel Plugin after a subpoena is served on the company. The plugin, litigation-legal in the anthropics/claude-for-legal repository, treats its outputs as drafts for attorney review rather than legal conclusions. To produce the triage and the memo for a served subpoena, counsel run:

```
/litigation-legal:subpoena-triage [path]
```